CB-GPT, short for Coinbase GPT, is an internal platform that Coinbase created for building AI-powered applications. According to Anthropic's case study on Coinbase, it allows teams to quickly prototype and launch new AI use cases. Varsha Mahadevan, Senior Engineering Manager at Coinbase, reported, "We've built over 35 to 50 applications."